A small script at a greenhouse-sensor company turns a text file of addresses into Google Cloud policy entries, and its author wants to know what format each line needs. The addresses are the accounts required by customer-owned storage in Enterprise Frontier Safeguards (EFS, in beta), the feature that stores a Claude workspace's Sealed Safety Data in your own bucket.

Inside an organization policy, every address carries the prefix `serviceAccount:`:

```text
serviceAccount:anthropic-efs-ingest@anthropic-storage-us.iam.gserviceaccount.com
serviceAccount:service-123456789012@gs-project-accounts.iam.gserviceaccount.com
```

The second line is the project's Cloud Storage service agent, written with your project's number.

The company's bucket project falls under `constraints/iam.managed.allowedPolicyMembers`. That constraint holds individual accounts, so the script adds the complete set to it: all seven Anthropic accounts plus the service agent. Any other sharing constraint that applies to the same project needs changing too.